A founder has received contract advice before in the form of crossed-out sentences with no reasons attached. When the vendor asked why a clause had to go, she had no answer. This time she wants both the changes and the reasoning in one document.

Claude can create a redlined contract, which is a copy with tracked changes, along with margin comments that explain each edit. The markup covers what to change and why it matters, much like having a legal team go through the document.

She shares the agreement, describes her business and asks for a redlined version with comments. In one example review of a vendor agreement for a Series B startup, Claude reported 19 edits. They included removing an auto-renewal clause that would have meant 2 more years, capping previously unlimited liability at 12 months of fees, and adding a right to export data in usable formats.